`web_fetch`, the Claude Platform tool for pulling the full content of specified webpages and PDFs into a conversation, carries two separate data handling statuses. Under HIPAA it is marked "Not eligible". Under zero data retention (ZDR) it is marked "Eligible", with restrictions for Covered Models. These statuses are independent: the ZDR entry does nothing to extend HIPAA coverage, so any workload that requires HIPAA eligibility cannot depend on `web_fetch`.